**Making, fetching and changing a Managed Agents session in Python**

A new Managed Agents session comes from a POST to `/v1/sessions`, and the Anthropic Python SDK wraps that request as the beta method `client.beta.sessions.create`. An existing session has the address `/v1/sessions/{session_id}`. Fetching it is a GET, exposed as `client.beta.sessions.retrieve`, whose only argument is the session ID. Changing it uses the POST verb, exposed as `client.beta.sessions.update`, which takes the ID plus request parameters. Whichever of these is called, the program gets back a `BetaManagedAgentsSession`.

```python
# client: Anthropic Python SDK client; params: request parameters
current = client.beta.sessions.retrieve(session_id)
changed = client.beta.sessions.update(session_id, **params)
```